**Telling a primary thread from a spawned thread on Amazon Bedrock**

A Claude Managed Agents session on Amazon Bedrock (beta) has one primary thread and zero or more child threads. Code that needs to know which thread spawned a given thread, or whether it is looking at the primary one, can check a single field on the session thread object. A thread ID in that field points to the spawning parent, and null is the value carried by the primary thread. The field is `parent_thread_id`.